Measuring how far an income statement line moved can be done in dollars, in percent, or, for margins and ratios, in basis points (1 bp = 0.01%). The dollar figure subtracts the prior period, or alternatively the budget, from the current period. The percent figure is (Current - Prior) / |Prior| x 100. These are the per-line calculations that Claude is told to make by the financial-statements skill, part of the finance plugin that Anthropic publishes in anthropics/knowledge-work-plugins.